A freight brokerage runs its back office on AWS and wants an agent that works through shipment disputes over many turns. The lead developer's first question is whether she can build it where the company already buys its cloud services, and whether the feature is generally available yet.

Claude Managed Agents is in beta, and its beta header value is `managed-agents-2026-04-01`. It is offered in beta on four platforms: the Claude API, Amazon Bedrock, Claude Platform on AWS, and Claude Models on Google Cloud (Anthropic managed). For the brokerage, that leaves two AWS routes, Amazon Bedrock and Claude Platform on AWS, alongside the Claude API itself. The status is beta on every one of the four, so choosing a different platform does not get her a generally available version.